**Q: Zoom RTMS handed me status code 3 and I have no idea what went wrong. What does it mean, and what should success look like?**

Code 3 is `STATUS_INVALID_SIGNATURE`, meaning that the signature is invalid. Success is code 0, `STATUS_OK`. Both belong to `RTMS_STATUS_CODE`, the enum of RTMS success and error codes.

According to the RTMS reference in the partner-built Zoom plugin for Claude, codes 1 to 7 each name something invalid:

| Code | Name | What is invalid |
|---|---|---|
| 1 | `STATUS_INVALID_MESSAGE_TYPE` | Message type |
| 2 | `STATUS_INVALID_RTMS_STREAM_ID` | RTMS stream ID |
| 3 | `STATUS_INVALID_SIGNATURE` | Signature |
| 4 | `STATUS_INVALID_PAYLOAD` | Payload |
| 5 | `STATUS_INVALID_EVENTS` | Event list |
| 6 | `STATUS_INVALID_EVENT_TYPE` | Event type |
| 7 | `STATUS_INVALID_MEDIA_TYPE` | Media type |